**Q: We're on Claude Platform on AWS. I heard custom tools in self-hosted sandboxes only work on the Claude API. True?**

That's mistaken. Custom tools in Claude Managed Agents self-hosted sandboxes are supported on Claude Platform on AWS as well as on the Claude API, and the status is identical on the two: beta. The beta header for the feature is:

```
managed-agents-2026-04-01
```

The feature lets the worker in your sandbox run tools that you implement. The agent emits an `agent.custom_tool_use` event, and the worker replies with a `user.custom_tool_result`. It also lets the worker wrap an MCP server inside your network as custom tools without a tunnel.